"Which of our instruction packs do requests actually carry?" A product manager at a language-learning app put the question to a backend developer, who went looking for a usage report on the uploaded packs and found none.

The packs are Agent Skills used through the Claude API, and the report does not exist: usage analytics are not currently available through the Skills API. Monitoring has to be built in the application. The developer adds application-level logging that records which Skills are included in each request, for example the grammar-drill and vocabulary-quiz Skills on a lesson request.

Logging is one of three monitoring habits. The team also collects feedback from users, and it reruns each Skill's evaluations periodically. Workflows and models evolve, and repeat runs detect drift or regressions in a Skill that passed at launch.